**Glossary: what counts as "the key" in a `limited` sandbox**

Claude Managed Agents (beta, header `managed-agents-2026-04-01`) restricts certain Claude API calls made from a `limited` cloud sandbox. The rules are phrased in terms of API keys, and the entries below show how other credentials map onto them. None of them offers a way around the restrictions.

**Claude API access token.** It fails in the same cases as an API key does.

**Session event.** Something sent to a session through the API. Sending one from a `limited` sandbox returns 400 with a key from the session's organization, and 400 or 403 with a key from another organization. Running a deployment or unpausing one has the same result. These errors arrive in stages from December 14, 2026.

**Self-hosted worker credential.** A self-hosted worker delivers its tool results as session events. If the worker runs inside a `limited` cloud sandbox, those deliveries fail under the session event rule above.

**Claude Code routine token.** For a request that triggers a Claude Code routine, the routine's token is treated as the key. A token from another organization gets 403, in stages from December 14, 2026.

**Trusted organization.** Trust makes no difference to routine triggers. A request that triggers another organization's routine returns 403 even if you trust that organization.

**Other Claude credential from another organization.** Any such credential fails on every call in the documented lists of restricted calls.